Last quarter, Kwame asked a colleague for a sales chart and got a pasted picture. When a number changed, nobody on the marketing team could fix it. Another time he was sent a script that drew the chart once and was never opened again. He wants something that his team can keep working on.

The Flourish Connector for Claude is described with that contrast in mind. Its marketplace listing says "No screenshots or throwaway code" and promises interactive, editable charts, created in the user's Flourish account. A condition comes with it: the charts have the access, collaboration, branding and publishing features that the user's plan includes. For Kwame, that means the sharing and branding options available on a chart are those of the plan he has, so that plan is the thing to check.